On his first day building an integration, a junior developer named Kwame writes a tool that checks whether a library book is available. His function produces the sentence "Available at the main branch," and he is unsure how to wrap it so the AI application calling the tool can read it.

In the Model Context Protocol (MCP), version 2026-07-28, a plain message goes back as a text content item inside the tool result's `content` field, which holds unstructured content. The item has two keys: `type`, set to `"text"`, and `text`, holding the string itself. The basic form is:

```json
{
  "type": "text",
  "text": "Tool result text"
}
```

For Kwame's tool, the item becomes `{"type": "text", "text": "Available at the main branch"}`, placed as one entry in the `content` array.